Up to 3,000 characters of guidance can be saved for Claude to follow across a Team or Enterprise organization, and a newly saved version may need as long as an hour before it's active across Claude products. An Owner or Primary Owner types that guidance into a text area and confirms it with the "Save changes" button. Both are found in the Organization instructions section.